What HTTP status came back, and for which method and URL? A middleware function in the Anthropic Python SDK, which wraps each HTTP request, can report all three on one line. It notes the target before forwarding, forwards with `call_next(request)`, and then looks at the returned object. That object, or a substitute, has to be the function's return value. The target comes from `request.method` and `request.url`, and the status from `response.status_code`.

```python
def report(request, call_next):
    target = f"{request.method} {request.url}"
    response = call_next(request)
    print(f"{target} returned {response.status_code}")
    return response
```